Full control over where Claude's scripts execute, combined with the safety of a sandbox, comes with engineering work attached. The developer builds and maintains a complex system, operates its infrastructure and handles communication between processes. If a tool depends on something external, the developer must also define a protocol so that the call runs outside the restricted container. This balance of benefits and burdens describes self-managed sandboxed execution, the self-hosted, sandboxed alternative to Anthropic-managed programmatic tool calling on Claude Platform.